Three different questions land on an in-house lawyer's desk in one morning. A manager names a regulation and asks what it says on one point. Outside counsel mentions a judgment by its citation only. A colleague describes a dispute and asks which rules apply.

The Aptus.AI - NextOS plugin, from the Claude marketplace, handles each of these kinds of request, and the lawyer can ask all three in natural language. Given a named law, regulation or supervisory document, it finds what that text provides on the user's point. Given a citation, it finds what the court ruling holds. Given only a description of a question, it finds which legislation and case law bear on it. The lawyer therefore starts from whatever he has: a title, a citation or a plain account of the problem.